**Q: My custom tool for a self-hosted managed agent wraps a slow, blocking library. I just put `async def` on it. Is that enough, and can a call get killed midway?**

Declaring it async isn't enough. Async tools for the Anthropic Python SDK's self-hosted environment runner (beta) must stay non-blocking. One option is to keep the async tool and run the blocking work through `anyio.to_thread.run_sync`. The other is to write a sync tool with the `@beta_tool` decorator; when that tool needs async code, it calls it with `anyio.from_thread.run`.

A call can indeed be cancelled before it finishes, either by an interrupt or by the 325 s limit. For that reason, shield whatever an async tool awaits during cleanup.